Exit status `2` from `axt-verify`, Anthropic's verifier for the beta Access Transparency transparency log, signals a usage or configuration error, and one cause is a state file that belongs to another origin. An origin is the fixed string identifying one organization's log, and child organizations each have a different one. A parent organization that checks several enrolled children with the same Compliance API key should give each child's verification its own state. That state is per child because the saved checkpoint, the signed commitment that later runs compare the log against, is per child.